# Which `claude plugin eval` command fits the moment?

This guide is for Claude Code plugin authors on v2.1.269 or later. An eval case is a prompt plus graders (pass/fail checks). An arm is one set of runs, with the plugin or without it.

**You have no cases yet.** Run `claude plugin eval init` and let Claude write them, which is the recommended route.

**You want to author a case yourself.** Run `claude plugin eval init --bare first-case`. You get a blank case called `first-case`, with a placeholder `prompt.md` and a placeholder `graders/criteria.md`, and nothing is executed. Fill in the files, then run `claude plugin eval .` from the plugin root.

**A generated case needs changes.** No command is needed. Generated cases are plain files, each a directory under the eval directory holding `prompt.md`, `case.yaml`, or both, and you can edit or add to them.

**You want to know what the plugin contributes.** Run `claude plugin eval .` and read `WITH`, `W/OUT`, and their difference `Δ`. First results most often show `Δ` around zero alongside a failing `tool_used: Skill` grader. That pattern says Claude isn't selecting the skill from natural wording. Revise the skill's `description`, rerun the same command, and compare.

**You are iterating on one case.** Limit it to one arm and one run, using a directory name from `evals/`:

```bash
claude plugin eval . --case <case-name> --runs 1 --ablation none
```

| Arms run | Score columns in the summary |
|---|---|
| Two | `WITH`, `W/OUT`, `Δ` |
| One | `SCORE`, `PASS%` |

**You think the change worked.** Go back to the default three runs to confirm it, since a lone run is noisy.